**Field guide: names you meet in a Claude code execution response**

The code execution tool lets Claude run Bash commands and edit files in a sandboxed container during a Messages API request. These entries cover the identifiers that a client reads most often.

**`"stream": true`**. This request setting delivers code execution events as they happen. No events about a command arrive while that command is running, so the stream pauses.

**`server_tool_use`**. A `content_block_start` event opens this block type when Claude begins a call. The block has an `id`, such as `srvtoolu_xyz789`, and a `name`, such as `bash_code_execution`.

**`input_json_delta`**. After the block opens, `content_block_delta` events carry the sub-tool's input as partial JSON:

```json
{"type": "input_json_delta", "partial_json": "{\"command\": \"python analyze.py\"}"}
```

**`bash_code_execution_tool_result`**. This is the outcome of a Bash command. It is never split into deltas: one `content_block_start` event holds all of it, including `stdout`, `stderr`, `return_code` and `content`. Its `tool_use_id` repeats the `id` of the `server_tool_use` block that it answers.

**`container`**. A request that has the tool but no `container` argument gets a new container. In the Python SDK, the ID is `response.container.id`. Sending that value as `container=` in a later `client.messages.create()` call that lists the tool again, for example `tools=[{"type": "code_execution_20250825", "name": "code_execution"}]`, returns Claude to the same files. Containers expire 30 days after creation.

**`code_execution_requests`**. This usage counter sits under `usage.server_tool_use`, alongside `usage.input_tokens` and `usage.output_tokens`:

```json
{
  "usage": {
    "input_tokens": 105,
    "output_tokens": 239,
    "server_tool_use": {
      "code_execution_requests": 1
    }
  }
}
```